"It only rewrites greeting-card verses, so why give it a shell?" asked a reviewer on the pull request for a stationery company's new agent. The author agreed and went looking for the smallest change.

One object does it in Claude Managed Agents (beta, header `anthropic-beta: managed-agents-2026-04-01`). Adding `{ "name": "bash", "enabled": false }` to the `configs` array of the built-in agent toolset entry, `agent_toolset_20260401`, creates an agent without the `bash` tool. `configs` holds per-tool overrides, so the other tools are unaffected by that object. The body for `POST /v1/agents` becomes:

```json
{
  "name": "Verse Rewriter",
  "model": "claude-opus-5-6",
  "tools": [
    {
      "type": "agent_toolset_20260401",
      "default_config": { "enabled": true },
      "configs": [
        { "name": "bash", "enabled": false },
        { "name": "web_fetch", "enabled": false },
        { "name": "web_search", "enabled": false }
      ]
    }
  ]
}
```

The two web tools are off as well, since rewriting verses doesn't call for the web.